Every Monday, a Python job at a property-management firm asks a Claude Managed Agents session for a digest of unresolved maintenance issues. The developer wants the agent's work to appear under one named step in the firm's traces. Wrap the Anthropic Python SDK call in your own OpenTelemetry span, after setting up SDK tracing in the application. Here `client` is the Anthropic client and `session` is an existing session; the method sits under the SDK's `beta` namespace:

```python
from opentelemetry import trace

tracer = trace.get_tracer("my-service")

with tracer.start_as_current_span("summarize_issues"):
    client.beta.sessions.events.send(
        session.id,
        events=[
            {
                "type": "user.message",
                "content": [{"type": "text", "text": "Summarize the open issues"}],
            },
        ],
    )
```

The `summarize_issues` span then contains the SDK span, which contains the Claude API span. Send all of them to one observability platform so that they show as one trace. If the sampler leaves the request unsampled, the API emits no spans for it.